**When a project search returns paths instead of hits**

Searching a project from the TypeScript Agent SDK does not always produce RAG (retrieval-augmented generation) matches. If the project's index isn't available, the answer is a plain array of path strings under `docs`. When the index can be used, the result instead sets the boolean `rag` to `true` and fills `hits`, whose entries may each include a `name`, a `doc_uuid` and some `text`. Since `hits` and `docs` are both optional, checking `rag` first shows whether indexed hits were returned. The operation is the `project_search` method of the `Projects` tool.